Configure Signing, Step 3 of the /signature-request skill in Anthropic's Legal Productivity Plugin, tells Claude to gather four kinds of detail. It asks who the signers are, with their names, emails and titles. It asks whether the signing order is sequential or parallel. It asks whether anyone needs to approve internally before the counterparty signs. And it asks which CC recipients should receive a copy of the executed document.